Two admins can see different things for one cloud account in the Verification Portal for Claude Platform. Say one of them began linking a Google Cloud project and hasn't finished verifying. The other admin finds the project listed as not linked. The cause is where the unfinished attempt is stored: before verification succeeds, only the browser of the admin who started it holds the attempt.